**Python snippet for summarizing old turns and keeping the last few with Claude?**

This is keep-tail compaction, in beta on the Claude Messages API. Slice the history, request a summary of the older slice, then rebuild the history if compaction took place:

```python
KEEP_TURNS = 2
split = -2 * KEEP_TURNS
older, recent = history[:split], history[split:]
summary = client.beta.messages.create(
    model="claude-opus-5-6",
    max_tokens=16000,
    system=SYSTEM,
    betas=["compact-2026-09-04"],
    messages=older,
    compaction={"type": "summarize"},
)
if summary.stop_reason == "compaction":
    history = [{"role": "assistant", "content": summary.content}, *recent]
```

`client` is `anthropic.Anthropic()`, `SYSTEM` is the conversation's system prompt, and `history` is your message list, where each turn is one `user` message plus one reply. The new history opens with an `assistant` message holding the summary content, followed by the untouched recent messages. With any other `stop_reason`, this code leaves `history` as it was.